Before claude.ai can distribute your organization's plugins from a Git repository, it needs to know which plugins exist and where each one is located. Organization sync, the feature that reads the repository into **Organization settings**, therefore works with a repository that carries such a listing. A repository with this listing is called a plugin marketplace, and the listing lives in the file `.claude-plugin/marketplace.json`.